**`plot.py` and the per-trial files of the tau2-bench sweep**

`plot.py` is the separate plotting script that Anthropic's eval-audit-and-sweep skill, from the "Picking the Right Model" workshop, tells Claude to write for a tau2-bench sweep. Its input is one `sweep_results_<trial>.json` per trial, where a trial is an independent rerun. The script globs those files, averages them, and emits `sweep_tokens.png`, `sweep_cost.png`, `sweep_latency.png` and `sweep_report.html`. The plots follow the encoding given in section 3 of the skill's `sweep.md`.